Overnight inquiries pile up, and a sales team lead loses the first hour deciding who takes which one while remembering who is on leave. On Anthropic's Japan team, business development representative Shahboz Ibragimov gave this job to an agent named Furiwake ("sorting"), as he described in October 2026. It is the first to run in the Nakama, his fleet of scheduled agents on Claude Managed Agents.

Furiwake reads the daily inbound queue and routes each lead to the right rep on the team. It balances the number of leads and the priority of each one, and it checks who is in that day. The aim is that every lead has an owner before anyone on the team starts the day. At the end of each run, Furiwake posts a report to a dedicated Slack channel covering every lead in and every lead assigned, which lets Ibragimov track the handoff.